Meredith administers developer tooling for a company with hundreds of repositories. She wants Claude Code to check its own code changes for vulnerabilities across all teams, and opening a settings pull request in every repository would take weeks.

The security-guidance plugin provides the in-session review, and administrators can enable it organization-wide by setting `enabledPlugins` in managed settings. The plugin's identifier is `security-guidance@claude-plugins-official`. In a single project's `.claude/settings.json`, the same key looks like this:

```json
{
  "enabledPlugins": {
    "security-guidance@claude-plugins-official": true
  }
}
```

Setting the key in managed settings covers the organization instead of one repository. Meredith still checks the plugin's prerequisites on developer machines: Python 3.7 or later on the `PATH`, and 3.10 or later for the agentic commit review or for model-backed reviews on third-party providers such as Amazon Bedrock.